**Pulling the server API key out of `.env` without copy-paste**

*The key for my self-hosted Claude Managed Agents server was generated into `.env`. Is there a one-liner to hand it to `ant`?*

Open a second terminal in the same `compose` directory as `.env`, and run:

```bash
export ANTHROPIC_API_KEY=$(grep '^CMA_SERVER__API_KEY=' .env | cut -d= -f2)
```

`grep` picks the `CMA_SERVER__API_KEY` line and `cut` keeps the value after the equals sign. That value is the server API key, which is separate from the Claude API key that the server uses for model calls. Also run `export ANTHROPIC_BASE_URL=http://127.0.0.1:8400` there. Reserve this terminal for the `ant` CLI, and leave `docker compose` commands in the first one, so that Compose doesn't pass these variables to the server.